**To save time I planned to push new connect tokens to every Docker Compose host at once while fixing our Claude Enterprise MCP tunnel's ID. Any reason not to?**

Yes. An added host, meaning any host other than the first, waits. During the credentials stage you store a connect token only on the first host, and only if its token isn't already on the correct tunnel's page. Added hosts store theirs when a later step calls for it.

With your own server certificate, that step is part of deploying: you correct `.env` on each added host that has a wrong value, store a connect token there if the ID is new, and apply the change one host at a time.